### Stopping before tools run on a finished turn

Imagine a turn that ends with `stop_reason` set to `max_tokens` while a Python application iterates the Claude API's beta tool runner with streaming on. The right move is to exit the loop at once. The same holds for every stop reason apart from `tool_use` and `pause_turn`. The call to avoid is `runner.generate_tool_call_response()`, because invoking it actually runs the tools; it does more than build a message.